Being among the first creative platforms that AI agents pay for directly is a stated goal of Magnific. The view behind it is that agents come with both a brief and a budget, and the company also wants a plan ready for whoever returns every day. The goal was set out in Anthropic's case study by Nacho Marcos, Magnific's Head of Enterprise Platform and Monetization.